**`bootstrapOidc`**

`bootstrapOidc` is an object key in Claude Desktop's configuration, available since version 1.10628.0, that describes the organization's OpenID Connect (OIDC) identity provider. The user signs in through a browser, and the app sends the resulting token as Bearer to the bootstrap server, the HTTPS endpoint that returns that user's configuration. With the key unset, the bootstrap sign-in uses a device code on the bootstrap server's own origin. Only an MDM profile or the local configuration file can set it.